A `with` statement is how Anthropic's Python example cleans up a driver for Claude's beta browser toolset. The driver, a `BetaAbstractBrowserToolset20260801` subclass named `MyBrowser`, works as a context manager, and the tool runner loop goes inside the block. The TypeScript SDK example handles cleanup differently, with `await browser.close()` in a `finally` clause. Below, `backend` is your browser wrapper and `url_policy` is your check on `navigate` URLs.

```python
with MyBrowser(backend, url_policy=url_policy) as browser:
    ...  # create and iterate the tool runner here
```